**I've just been handed our Inference hooks project. What does a typical server do with the transcript?**

Most often, data loss prevention (DLP). Inference hooks let a Claude Enterprise organization run an AI security server that allows or denies governed prompts before inference. In the DLP pattern, which is the most common deployment, the server forwards the transcript to the organization's DLP scanner and denies prompts that carry regulated or classified material.

A second pattern is the policy engine, where the server enforces your own rules before the model runs. Model allowlists, project-scoped restrictions and working-hours controls are examples of such rules.